**Before I switch on schema-enforced JSON for Claude, what should I expect on the bill?**

Expect two things when you use JSON outputs (`output_config.format`) on the Claude API.

The first applies routinely. Claude automatically receives an additional system prompt that explains the output format. You don't write it, but it raises your input token count slightly and costs tokens the way any other system prompt does.

The second is uncommon. In the rare case that Claude isn't able to match your schema, you might still be billed for the request, so don't assume that a mismatched response is free. On models later than Claude 5.5, a stop reason can tell you when such a mismatch has happened.